Should a backend script that only stores Claude's finished answer bother with streaming? In the Claude API Python SDK the answer is yes, since streaming is the recommended default even in that case. A streamed request has timeout protection, and the script still needs no logic for separate events. It opens a stream with the SDK client and asks for the whole message with `.get_final_message()`.

```python
with client.messages.stream(
    model="claude-opus-5-6",
    max_tokens=64000,
    messages=[{"role": "user", "content": "Write a product description"}]
) as stream:
    message = stream.get_final_message()
    print(message.content)
```